A television writers' room wants a continuity checker that reads every script of a long-running series at once. The developer had been slicing scripts into batches, and contradictions between distant seasons slipped through.

A 1M token context window lets far more text fit in one request. On February 5, 2026 it became available in beta for Claude Opus 4.6, in addition to Claude Sonnet 4.5 and Claude Sonnet 4. At that time, long context pricing applied to requests exceeding 200k input tokens.

The terms changed afterward. On March 13, 2026 the 1M window left beta for Claude Opus 4.6 and Claude Sonnet 4.6, at standard pricing and with no beta header. On March 30, 2026 Anthropic announced that the beta for Sonnet 4.5 and Sonnet 4 would be retired on April 30, 2026, and pointed users to Sonnet 4.6 or Opus 4.6.